**Inconsistent verdicts: edit the field description, leave the rules alone**

Suppose a comment linking to a blog is flagged on one run and blocked on another because the `promotional` field is judged differently. Rewriting rules or patching the engine is the wrong response. Tighten the wording that describes `promotional` in the extraction schema, then re-run the eval and see whether the result moves. Only a single field and a single description change, and a single number in the results table shows the effect. This is the fix path recommended in "Content policy enforcement with Claude", the Claude Cookbook guide to compiling policy into deterministic rules.